Fetching a skill with AWS credentials

Graham runs infrastructure for a retailer that uses Claude Platform on AWS. He copied a colleague's skill lookup, which targets `api.anthropic.com` with a bearer key, but what he has is AWS credentials.

On Claude Platform on AWS, the beta Get Skill request goes to a regional host and is signed with SigV4, the AWS request signature that curl applies through `--aws-sigv4`:

```bash
curl https://aws-external-anthropic.$AWS_REGION.api.aws/v1/skills/$SKILL_ID \
    -H 'anthropic-version: 2026-10-21' \
    --aws-sigv4 "aws:amz:$AWS_REGION:aws-external-anthropic" \
    --user "$AWS_ACCESS_KEY_ID:$AWS_SECRET_ACCESS_KEY" \
    -H "x-amz-security-token: $AWS_SESSION_TOKEN" \
    -H "anthropic-workspace-id: $ANTHROPIC_AWS_WORKSPACE_ID"
```

The region appears twice, in the host name and in the signing string. The access key ID and secret go in `--user`, the session token goes in `x-amz-security-token`, and `anthropic-workspace-id` names the workspace. The path remains `/v1/skills/$SKILL_ID`.